Session duration and IP allowlists remain child organization settings in Claude centralized management, which is in beta on Enterprise plans. During the beta, session duration stays with each child organization, meaning each individual Claude organization under the company's parent organization. Each child organization also keeps its own IP allowlist, while controls such as SSO and verified domains move to the parent console at admin.claude.com.